**Where do I check our team's monthly API credits, and will API usage end up on our Claude Team bill?**

Look in the Claude Console. A Claude Team plan's monthly API credits appear under Settings > Billing in the Console organization linked to your plan, where all credits are listed with their amount and expiry date. Note that this is the Console's billing page, which is a different place from Organization settings > Billing, where owners manage the Team plan's payment method and billing details.

On your second question, the answer is no: that API usage is never charged to your Claude plan.